An advisor heading into a review meeting needs to know what the client is still waiting to hear, what the advisor promised to deliver, what has changed in the client's life (job change, new grandchild, home purchase, health, inheritance) and whether the client's messages suggest concern or dissatisfaction. Those are the four items Claude pulls out of client correspondence, read from a mailbox such as Gmail or Outlook, when it runs the `/pre-meeting` skill in Anthropic's Claude for Financial Advisors plugin.